**Nervous about this one. If I delete a Claude Managed Agents session, do I lose the agent, its memory, or the files I uploaded?**

Those all survive. In Claude Managed Agents (beta), memory stores, vaults, skills, environments and agents are independent resources, and deleting a session leaves them untouched. Files that you uploaded through the Files API are unaffected too. What you lose is whatever belongs to the session: its record, events and sandbox, plus the files that the session itself produced. Those output files are scoped to the session and are permanently deleted along with its filesystem. For example, a CSV you uploaded through the Files API remains, while a report the agent wrote from it disappears unless you download it first.